`ccd-session-secrets/<session-id>/` is a directory within the application-data directory of Claude Desktop on third-party (3P). It holds the short-lived AWS credentials files of a session on Amazon Bedrock or Claude Platform on AWS with in-app AWS sign-in. A session on Google Cloud's Agent Platform writes no file there. The directory has owner-only permissions: mode `0700` on macOS and per-user ACLs on Windows. It is created when the session starts and removed when the session ends. The app also sweeps the whole directory at each launch, at each quit, and when the user signs out of the inference provider.